Ines maintains an open-source MCP client library and wants to add caching of server tool lists. A search turns up SEP-2549, "TTL for List Results", and she is about to copy its rules straight into her code as the final word.

The proposal is useful for understanding the design, but it is not the authority on current behavior. SEP-2549 is a Standards Track proposal for the Model Context Protocol (MCP), created on 2026-04-09 by Caitie McCaffrey, who also sponsored it. It reached Final status and is preserved as a historical record of the design as accepted. Any change made to the protocol after finalization is not reflected in it.

Ines should read SEP-2549 to learn why time-to-live (TTL) caching hints were proposed, then take her binding requirements from the current MCP specification and its changelog.